**Automatic retries in Claude Tag**

An automatic retry in Claude Tag is what follows a Slack thread message in which Claude says it will retry automatically, such as the one beginning "I hit repeated API server errors". The same conversation wakes again on its own, up to three times. The wait that Claude names grows with each retry. If the user posts a newer message in the thread, that message cancels the pending retry.